**Handoff memo: wiring the support-summary agent into our Python service**

To the backend team,

The support-summary agent is finished in the Claude Console, where I configured it with the agent builder for Claude Managed Agents (beta). The remaining work is to start sessions with it from our service.

You need two identifiers, and both are copied from Console: the agent ID, which begins `agent_` in the sample below, and the environment ID, which begins `env_`. Your code references them each time it creates a session. With the Python SDK, where `client` is the SDK client, the call has this shape:

```python
session = client.beta.sessions.create(
    agent="agent_01J8XkN5uT3vHpLqRfWdY2",
    environment_id="env_01K2mPsT7hNwR4jXuLvCqD8",
    title="My first session",
)
```

Those IDs are sample values, so substitute the ones that Console shows for our agent. Watch the parameter names, since they are not parallel. The agent ID is passed as `agent`, while the environment ID is passed as `environment_id`.

Managed Agents requires the beta header `managed-agents-2026-04-01`. Beta headers open up experimental features and new model capabilities ahead of their arrival in the standard API, so please confirm that our requests carry this one.

You may wonder where the agent's summary format comes from. I attached our custom summary skill through the builder's Skills field, which draws on the organization's library and accepts both custom skills and Anthropic skills. The skill is part of the agent definition, and the session call above has no argument for it.